**Is `CacheControl` only for text blocks?**

*My understanding was that in the Claude C# SDK, prompt caching can only be marked on a `TextBlockParam`, such as a system prompt block. My requests carry a lot of tool definitions, so that seems limiting. Is that right?*

That's not the whole picture. `TextBlockParam` has a `CacheControl` property, but Anthropic's C# SDK exposes the same property name in two further places. Tool definitions have it as `Tool.CacheControl`, which is the one relevant to your tools. The request itself has it too, as the top-level `MessageCreateParams.CacheControl`.

After adding it, check that caching is happening by reading `response.Usage.CacheCreationInputTokens` and `response.Usage.CacheReadInputTokens` on the response.